**Sending MCP caching hints without negotiating first**

A developer adding cache hints to a Model Context Protocol (MCP) server might look for a capability that client and server have to negotiate beforehand. The design calls for no such step. The hints are fields on the results themselves: `ttlMs` carries the time to live in milliseconds, and `cacheScope` marks the response `"public"` or `"private"`. SEP-2549 "TTL for List Results", the Final proposal created 2026-04-09 that introduced both, lists the absence of capability negotiation among its backward-compatibility points. It does not reflect protocol changes made after finalization.